**Filling in the software line of a lab budget**

A lab manager in a university materials engineering group needs a figure for next year's AI tools. Ten people will use Claude, and the professor wants the higher tier for three of them.

On the Claude Team plan for scientists, the discounted Team subscription for verified academic and non-profit research groups, the arithmetic is short. Standard seats cost $0 per user per month. Premium seats cost $15 per user per month, or $180 per user per year with annual billing. Seven Standard seats add nothing, and three Premium seats come to $45 a month, or $540 a year when billed annually.

Those rates last for 12 months from the date the group signs up. Final pricing is confirmed after verification, so the manager should treat the figure as provisional until then.